Grace, an engineering manager, gets the same complaint from three teammates: each believed Claude Code was running on a Claude subscription, and each found otherwise. She wants a short checklist for onboarding.

Three common mistakes around the `ANTHROPIC_API_KEY` environment variable belong on it. The first is saving a key in a shell configuration file, such as `~/.zshrc` or `~/.bash_profile`, and forgetting that it is there. The second is changing an environment variable without restarting the terminal afterward. The third is taking for granted that the subscription is in use while an API key is configured in the environment. Claude Code ranks that key above the subscription and charges its account at API pay-as-you-go rates. Grace's checklist can tell teammates to keep the variable unset for subscription use, restart the terminal after each change, and run `/status` in Claude Code periodically to see the active authentication method.